A bowling alley's lane-booking program is a desktop application that can only be worked with a mouse and keyboard. The owner's developer wants Claude to look at it and click, and dreads having to code every possible action first.

The computer use tool fits: Claude receives screenshots of a desktop and uses the mouse and keyboard. In the Python and TypeScript SDKs, the beta class for it is `BetaAbstractComputerToolset20260801`. A driver is a subclass with one method per tool, such as `screenshot` or `left_click`.

There are 17 tools, and a driver may cover only some. Those it implements are on by default, and the rest are sent to the API as disabled.

A partner's driver is the place to start. For writing one, the claude-quickstarts repository has a minimal VNC example in `computer-toolset`, in both languages. It isn't production code.